`deny_reason` is the field of an Inference hooks verdict in which a Claude Enterprise organization's AI security server states why it denied a particular request. Its text opens the blocked-by-policy message that the user sees. The second part of that message is a standing message configured by the organization's administrators, for example who to contact or where to request an exception. If administrators haven't configured one, a built-in default takes its place and directs the user to contact them.